Issuers face strict liability, underwriters and directors have due diligence defenses, and damages are defined by statute: these are the cautions that Anthropic's claude-for-legal repository attaches to one securities claim in the claim-chart skill's element templates. The claim needs a security acquired under a registration statement, a material misrepresentation or omission in that statement, and tracing of the plaintiff's shares back to the allegedly defective statement. This three-element baseline, which the governing statute or pattern instruction overrides, is the template for §11 of the Securities Act.